**Exporting a custom artifact as an HTML file**

*Question:* I want to save my Claude-built tracker as a file. If I export it, I get the same working tool, with the saved rows and the built-in Claude box all running, yes?

*Answer:* You get the file, but some parts stop working in it. To export a custom artifact, choose Export in the artifact's title menu and pick HTML. In the exported copy, three kinds of feature no longer function: the parts that save entries, the parts that use Claude, and the parts that use connected tools such as Asana, Google Calendar, or Slack. If you want software you run yourself outside Claude, ask Claude for the artifact's code and build the full version in Claude Code.